# Troubleshooting Claude Code: keys, dialogs, and a locked config file

**Backspace deletes a whole word in a Windows terminal.**
The cause is how Claude Code interprets the `0x08` byte, also written `^H`. On Windows it treats that byte as Ctrl+Backspace, unless `TERM_PROGRAM` is `mintty` or `TERM` is `cygwin`; on macOS and Linux it treats it as plain Backspace. Setting `CLAUDE_CODE_BS_AS_CTRL_BACKSPACE` to `0` forces plain Backspace, and `1` forces Ctrl+Backspace. Both values replace the platform default.

```powershell
$env:CLAUDE_CODE_BS_AS_CTRL_BACKSPACE = "0"
claude
```

**The conversation is dim behind `/model` in fullscreen rendering.**
Give `CLAUDE_CODE_DIM_BEHIND_DIALOGS` the value `0` and the conversation stays at full brightness behind command dialogs. The value `1` dims it, unless `CLAUDE_CODE_ACCESSIBILITY` is `1`. Claude Code v2.1.346 or later is required.

**"This session belongs to another account" appears.**
This dialog concerns continuing a session that was started under a different account or organization. If you continue, your current account receives the session's history, including the contents of files Claude read. `CLAUDE_CODE_DISABLE_ACCOUNT_DIALOG=1` turns the dialog off on v2.1.337 or later. When the dialog still shows, check where the variable lives, because Claude Code ignores it in project and local settings.

**`claude mcp add` fails while waiting on `~/.claude.json`.**
A command that adds or removes a `user` or `local` scope MCP server needs the lock on that file, and with no override it keeps trying for about 10 to 20 seconds before failing. On v2.1.318 or later, `CLAUDE_CODE_CONFIG_LOCK_WAIT_MS` sets the wait in milliseconds. Only a longer wait is useful, since a shorter value changes nothing.

```bash
export CLAUDE_CODE_CONFIG_LOCK_WAIT_MS="60000"
```